`/charge-point` and `/charge-points` are two separate commands in the Monta plugin for Claude. The singular `/charge-point` gives a deep dive on one Monta charge point, covering its status, connectors, recent charges, statistics and logs. The plural `/charge-points` lists Monta charge points with their current state, and the list can optionally be filtered by site, team or state.